**Before I sketch a database schema that mirrors our Claude skills, how is the data organized on the API side? One flat list?**

It has two levels. The Claude Platform Skills API treats skills as the top-level resource and nests versions under each skill.

```
Skills:    /v1/skills
           /v1/skills/{id}
Versions:  /v1/skills/{id}/versions
           /v1/skills/{id}/versions/{version}
```

Each level has a collection path and a path for a single item. Both version paths begin with the parent skill's path, so you reach a version through its skill's ID. In schema terms, that suggests a skills table and a versions table in which every version row points back to one skill.